Time on the typical task fell 84% on the DRACO research benchmark, 30% on Humanity's Last Exam and 47% on Anthropic's internal physics set after one setting changed for a single Claude Opus 5.5 agent on the Claude API. Scores dropped by 13.3, 3.4 and 14.0 points on those same sets. Both the savings and the score loss exceeded those from telling the agent that time matters and showing it an elapsed-time clock. The setting was effort, lowered from `medium` to `low`.